The **Test setup** failure "Another organization's External Storage", in Enterprise Frontier Safeguards (beta) storage on Amazon S3, doesn't force you out of an AWS account that another organization has used. Keep the account, check that you deployed the file the Claude Console's **Connect storage** dialog gives you for this bucket, and test again. If the test still fails, or no other organization has used the account, use a new bucket name with a key and roles of its own.